Claude Mythos Preview appears in only one platform's availability list for adaptive thinking, in which Claude sets its own reasoning length for each request. Alongside it are Claude Haiku 5.5; Claude Sonnet 4.6, 5, 5.5 and 5.6; Claude Opus 4.6, 4.7, 4.8, 5, 5.5 and 5.6; Claude Mythos 5, 5.1 and 5.2; and Claude Fable 5, 5.1 and 5.2. That platform is the Claude API, where all of these models have the feature in both Managed Agents and the Messages API.